**Decision Guide: Does Paxton Legal Research Fit the Task?**

Paxton Legal Research is Paxton's listing in the Claude marketplace. The questions below show which tasks it covers.

**Is the question about U.S. law, and do you want sources you can check?**
That is the connector's purpose. It is built for researching U.S. law inside Claude, and it gives citations that the user can open and verify.

**Do you need to search your own matter files?**
It does not do this. The connector searches legal sources, and a user's private matter files are outside what it searches.

**Do you need to change or upload a document?**
The connector cannot edit documents and cannot upload them. It is read-only.

**Do you already have a Paxton account?**
If so, you connect by signing in with that account. According to Paxton, MCP (Model Context Protocol) is included with no separate MCP fee, and the connection relies on the account and organization access that you already hold.

**Do you want confirmation that an authority settles the point?**
The connector does not supply that. Paxton's listing cautions that neither search results nor citation relationships establish that an authority is controlling, current, or sufficient for a legal proposition. It also says that legal research requires professional review, so that review remains necessary after any search.